Each night, a developer at a wine wholesaler needs to bring the call center's phone directory in line with the customer list: add new buyers, correct changed entries and remove closed accounts.

The Zoom Contact Center API stores these people as contacts inside an address book, so each of these paths includes the book's ID. The Zoom plugin for Claude, a partner-built plugin in Anthropic's knowledge-work-plugins repository, lists the operations in its Contact Center reference:

```
GET    /contact_center/address_books/{addressBookId}/contacts               listContacts
POST   /contact_center/address_books/{addressBookId}/contacts               createContact
GET    /contact_center/address_books/{addressBookId}/contacts/{contactId}   getContact
PATCH  /contact_center/address_books/{addressBookId}/contacts/{contactId}   updateContact
DELETE /contact_center/address_books/{addressBookId}/contacts/{contactId}   contactDelete
```

His job calls GET on the `contacts` path to see who is there and POST on the same path to add a buyer. Corrections use PATCH and removals use DELETE, both on the path that ends in `{contactId}`. The delete operation's ID is `contactDelete`.